**Decision guide: what comes before your first Claude request on Google Cloud?**

Claude is available through a Google Cloud project under two offerings, and the work that precedes a first request depends on which one you pick.

*If you want the Claude API's own endpoints and request format,* choose Claude Models on Google Cloud (Anthropic managed), where Anthropic operates the Claude API. Getting started has two stages: set up your account, then make your first request. Your project gets a new Anthropic organization, and in the Google Cloud console the offering is the option labeled **Anthropic managed**. A request looks like any Claude API call, with `model` in the body and an `anthropic-version` header. It goes to `claude.googleapis.com`, and the URL includes your workspace ID.

*If you want Claude as part of Google Cloud's Agent Platform,* choose Claude Models on Google Cloud (Google managed), where Google operates the models. Here the opening move is installing an SDK, and the first request follows. No Anthropic organization is involved, but the project needs the Agent Platform API, `aiplatform.googleapis.com`, enabled. The request format swaps places: `model` goes in the URL and `anthropic_version` goes in the body.

| Question | Anthropic managed | Google managed |
| --- | --- | --- |
| First stage | Account setup | SDK installation |
| Second stage | First request | First request |
| Who manages rate limits? | Anthropic | Google Cloud |
| How is it billed? | Google Cloud Marketplace | Google Cloud, as Agent Platform usage |

Both offerings use the Anthropic SDK for your language, so SDKs are not exclusive to the Google managed path. The client name tells them apart: it contains `GoogleCloud` for Anthropic managed and `Vertex` for Google managed, all lowercase in Go.